**Pairing session transcript: attaching a repository in Claude Managed Agents (TypeScript SDK)**

Two developers are wiring resources into a session in Claude Managed Agents (beta). Resources are the items attached to a session, of type `file`, `github_repository` or `memory_store`.

**Ines:** I typed `client.beta.sessions.resources.create`, like we did for sessions and environments. Is that right?

**Tomas:** Not for this one. The method is `client.beta.sessions.resources.add`, in both TypeScript and Python. It maps to AddResource, `POST /v1/sessions/{session_id}/resources`, which attaches a `file` or a `github_repository`.

**Ines:** So I can loop over our three inputs: the repository, the spec file and the memory store.

**Tomas:** Only the first two. AddResource doesn't attach `memory_store` resources, so the store goes in when we create the session.

**Ines:** How do I check what ended up attached?

**Tomas:** `GET /v1/sessions/{session_id}/resources` lists everything on the session. For a single item, use `/v1/sessions/{session_id}/resources/{resource_id}`. `GET` reads it, `POST` updates it, and `DELETE` takes it off the session. The SDK methods are `list`, `retrieve`, `update` and `delete` under `client.beta.sessions.resources`.

**Ines:** Our staging setup uses a self-hosted environment. Does the same code run there?

**Tomas:** It doesn't. A session in a self-hosted environment accepts one resource type, `memory_store`, supplied at session creation. Both `file` and `github_repository` are rejected, so skip the `add` calls for those sessions.

**Ines:** And the beta header?

**Tomas:** The SDK sets `anthropic-beta: managed-agents-2026-04-01` on `client.beta.sessions.*` calls. We only send it ourselves in raw HTTP requests.